Once constructed, the beta `AnthropicGoogleCloud` client for Claude Models on Google Cloud (Anthropic managed) is used just like `Anthropic()`, the regular Claude API client. In Python:

```python
from anthropic import AnthropicGoogleCloud

client = AnthropicGoogleCloud()
client.messages.create(...)
```

Calls under `client.beta.sessions.*` follow the familiar form as well, and the platform's clients in other languages work on the same principle. Availability on this platform is determined per feature, so check the feature limits before depending on a particular call.